So that later webhook events have a record to update, the Zoom plugin's meeting dashboard example (`anthropics/knowledge-work-plugins`) saves a meeting as soon as it is fetched. The record spreads in Zoom's details, starts `participants` and `events` as empty arrays, and is marked `tracking_status: 'active'`. Failures pass through whatever HTTP status the upstream error carried and fall back to 500 without one. The route doing this is `GET /api/meetings/:meetingId`.

```javascript
app.get('/api/meetings/:meetingId', async (req, res) => {
  try {
    const { meetingId } = req.params;
    const details = await getMeetingDetails(meetingId);
    meetings.set(meetingId, {
      ...details,
      participants: [],
      events: [],
      tracking_status: 'active'
    });
    // ...
  } catch (error) {
    res.status(error.response?.status || 500).json({
      success: false,
      error: error.message
    });
  }
});
```